Turning scattered knowledge into productivity has been a goal for decades, and one argument holds that AI agents can finally help reach it if they have the right context. On this view, the context that makes agents useful is the conversation that surrounds the work. Slack's Chief Product Officer, Jaime DeLanghe, makes this case in her essay titled "The Work is the Conversation."